Knowledge Base Navigation is the domain index in Anthropic's warehouse analytics skill template, the outline of agent instructions appended to the June 3, 2026 article "How Anthropic enables self-service data analytics with Claude". It has one entry per business domain, a few dozen in total. Each entry points to a reference file named on the pattern `references/[domain].md`, and it can also give the kinds of questions the domain is used for, its key tables and a dashboards catalog. The first placeholder entry reads:

```markdown
### [Domain A] → `references/[domain_a].md`
- **Use for**: [kinds of questions]
- **Key tables**: [...]
- **Dashboards**: `references/[domain_a]_dashboards.json`
```